**"Latency" means three different things on my team. What does the first decision rule need to say before we test Claude API changes on our eval?**

Rule 1 of the five rules in a measured latency search names two things: which wait is being measured, and at which percentile. Write both down before the first comparison. There is one addition when the user also watches a second wait that has a limit on it. That limit belongs in rule 1 too, and it is held to the same test as the quality bar. Under that test, a point estimate within the noise of the threshold gets another pass before it is called either way.